**Q: A number of our teachers already have their own Claude for Teachers accounts. What does the district gain by creating an organization?**

A Claude for Teachers school or district organization adds three things at the organization level. It has one set of K-12 terms and a data processing agreement, accepted once for everyone. It has the standard Enterprise admin controls: verified domains, single sign-on (SSO), automatic account creation, roles, usage, and the Compliance API. It also has a way to bring existing teacher accounts on your email domain into the organization, which addresses the teachers who already signed up individually. The organization is a free Claude Enterprise organization for US K-12 schools and districts.